**Non-deterministic guidance as the usual choice in Claude Code**

Non-deterministic guidance, meaning written instructions such as a prompt or `CLAUDE.md` that Claude reads and decides on, is what users want most of the time in Claude Code. Almost every guideline has exceptions. Current Claude models are good at reading the code in front of them and judging whether a guideline fits, so Claude is usually better placed to make that call than a rule written in advance.